**Replayed-thinking count: 0. Causes?**

Three are worth checking in a Claude API preserved-thinking capture, where that count is the number of earlier thinking blocks a request sends back for verification. First, the request may open its conversation, and an opening request replays nothing by definition. Second, an adaptive-thinking model may answer a short turn with no thinking block at all. Claude Fable 5.1 at its default effort often does this, so a slice made of short exchanges can carry no thinking anywhere. Third, your harness may strip thinking before sending, which leaves the check with nothing to verify. In each case a clean result reflects the capture and shows nothing about whether your history edits are safe.